**Cloud sessions and the usage-report Project in Claude Code**

A Claude Code cloud session follows its own rule for attributing usage to a claude.ai Project: it sends only the Project that Anthropic's servers assign. The session's environment must run Claude Code v2.1.332 or later for the Project to be sent. Claude Code might not send one if the session fails any of three requirements: sign-in with a claude.ai account, direct use of the Anthropic API, or `CLAUDE_CODE_ATTRIBUTION_HEADER` not being set to `0`.